**Q: I'm new to Claude Code. My terminal says "Context limit reached", but a teammate running a script sees "Prompt is too long". Are these two different problems?**

They are the same error. It means the conversation plus any attached files is larger than the model's context window. Claude Code words it differently depending on where it appears. An interactive session displays:

```text
Context limit reached · /compact or /clear to continue
```

If `DISABLE_COMPACT` is set, that line offers only `/clear`. Output from `claude -p` and the session transcript keep the plain wording `Prompt is too long`. Longer variants, such as the one reporting that automatic compaction failed, keep the `Prompt is too long ·` wording even in an interactive session.